Claude Design is the tool credited in the campaign example on Anthropic's Artifacts page, titled "Plan and stage your next campaign". The work starts from the user's numbers in Intuit QuickBooks. It yields a promotion plan, branded assets from Canva, and a send staged in HubSpot. The user decides what goes out and when.